Wanting to tag usage by department, an IT administrator at a university adds a label called `User.Department` to her Claude apps gateway configuration. The gateway then won't boot, and the error message points at that label.

Names under `telemetry.resource_attributes`, the `gateway.yaml` key for fixed telemetry labels, may not be reserved names, and changing the capitalization doesn't get around the rule. Reserved are:

* every name beginning with `user.`, `enduser.`, or `identity.`
* `service.name` and `service.version`
* `claude.deployment_mode`
* `host.arch`, `os.type`, `os.version`, and `wsl.version`

`User.Department` begins with `user.` once case is ignored, so it is rejected. A label that breaks a rule stops the gateway from starting, and the startup error tells her which label is at fault. She switches to a name outside the list, such as `service.namespace`. The key needs Claude Code v2.1.281 or later on every gateway replica.